The values `2026-10-21` and `managed-agents-2026-04-01` appear in the example request for retrieving a Managed Agents session thread on Amazon Bedrock, a beta Claude API operation. The date goes in the `anthropic-version` header, which takes a string. The beta name goes in the `anthropic-beta` header, which takes an array of AnthropicBeta values. Get Session Thread (Amazon Bedrock) marks both headers as optional.